A full seat tier blocks assignments in Claude for Government directory provisioning until they are retried. If a new person's mapped or marked tier has no free seats, provisioning doesn't add them yet. An existing member whose mapped tier is full keeps their current tier or stays **Unassigned**. These people are tried again at each full reconciliation, which changing seat allocations or mappings starts, and also when the directory updates their entry.